Claude does not read everything in a Skill at once. It begins with just the name and description. If the Skill turns out to be relevant to the task, Claude loads its full instructions, which run under 5k tokens. Extra linked files come in last, and only when the work needs them. This staged approach keeps operations efficient while deep expertise stays available on demand, and in Claude Skills it is called progressive disclosure.